**Q: I'm an assistant secretary about to configure the corporate-legal plugin. What should I have in my head before the board questions start?**

The Board & Secretary module, Part 2B of the cold-start-interview skill in Anthropic's claude-for-legal repository, takes about 3–4 minutes if active. It asks about your formal role, board size and composition, committees, your board materials tool (such as Boardvantage, Diligent or BoardEffect), and the number and rough timing of regular meetings.

Be ready to describe your minutes practice, and whether you use written consents in lieu of meetings and with what limits. It also asks which annual governance items you manage, such as director elections, auditor ratification, equity plan approvals, say-on-pay if public, and the annual board self-assessment. Answers are written to `## Board & Secretary` in the plugin config.